**Q: Can I find out how many tokens my prompt is before actually sending it to Claude? Python.**

Yes. The Anthropic Python SDK has a token counting method for the Claude API, `client.messages.count_tokens(...)`. Give it the model, the conversation and the system prompt that you plan to send, then read the `input_tokens` attribute from the result:

```python
import anthropic

client = anthropic.Anthropic()
system = "You summarize documents."
messages = [{"role": "user", "content": "Summarize the key points"}]

count_response = client.messages.count_tokens(
    model="claude-opus-5-6",
    messages=messages,
    system=system
)
print(count_response.input_tokens)
```

The number describes the input side of the request. Running this check before `client.messages.create(...)` is a cost optimization step, since the count is what you need to estimate input cost.